The video room on a language school's website has appeared without its styling. The school's only front-end developer, who builds the site with Vite, wants to know what was missed.

He is using the Zoom Video SDK UI Toolkit, Zoom's prebuilt video interface for the web. The partner-built Zoom plugin for Claude, in the anthropics/knowledge-work-plugins repository, covers this symptom on its UI Toolkit troubleshooting page under "CSS Not Loading / UI Looks Unstyled". The first check is that the app imports the toolkit's own stylesheet from this path:

```
@zoom/videosdk-ui-toolkit/dist/videosdk-zoom-ui-toolkit.css
```

A second check applies when a bundler, the tool that packages an app's code and assets, is involved. The page says to verify that CSS handling is enabled, and it names Vite and Next.js. The developer therefore confirms both the import and his Vite setup.